Mei, a computer science student, watches Claude Code open several files after she asks it to explain a bug in her group project. She is curious how a language model can reach files on her laptop.

The answer lies in the first stage of Claude Code's agentic loop, the cycle of gathering context, acting and verifying. To gather context, Claude Code interacts with the model, and the model returns one of two things. It may return text. It may instead return a tool call, a request to use a capability such as a file-reading tool, and Claude Code can execute that call. When Mei sees files being read, the model has returned tool calls and Claude Code has carried them out. She only needs to describe the bug in her prompt, and Claude collects the context it needs.